Worried about memory use, a developer at a podcast-production company decides to shrink every size-related number in the settings file of a self-hosted Claude Managed Agents server. The agent there edits show notes over long sessions, and the plan is to cut the byte limits to a few hundred kilobytes.

Two of those numbers need care, because reaching them can permanently end a very long or large session. `limits.max_event_read_bytes` caps the bytes of one thread's events that the server reads into memory. `limits.max_model_request_bytes` caps the bytes of messages that one model call can hold. If either one is changed from its default, the new value should be at least 1 MiB, so the planned values are too small. The defaults are `0` (based on memory) for the event read limit and `67108864` (64 MiB) for the model request limit.